**Q: Which callbacks count as "session events" in the Zoom plugin's Linux Video SDK bot, and does the error one give me more than a single code?**

There are three, and the error callback carries two values. `BotDelegate`, the C++ class that subclasses `IZoomVideoSDKDelegate` in the session-join example of the Zoom plugin (anthropics/knowledge-work-plugins), groups these overrides under session events:

```cpp
virtual void onSessionJoin() override;
virtual void onSessionLeave() override;
virtual void onError(ZoomVideoSDKErrors errorCode, int detailErrorCode) override;
```

`onSessionJoin()` and `onSessionLeave()` take no parameters. `onError` receives a `ZoomVideoSDKErrors` value named `errorCode` and an `int` named `detailErrorCode`. The example's implementation prints both values, then switches on `errorCode` with cases such as `ZoomVideoSDKErrors_Auth_Error` and `ZoomVideoSDKErrors_Session_Join_Failed`.